**I'd guess the sensor data is the most valuable evidence in a breakdown diagnosis. Is that how the Claude for Manufacturing chain sees it?**

No. The breakdown-to-next-report skill gives that place to the free-text close-out notes in the maintenance history, calling them "the highest-signal input and the least used." Its reasoning is that these notes hold what technicians actually wrote about what they found, in prose that nobody ever aggregates. Sensor data still matters. The skill tells Claude to read four things together: the recent sensor window, the maintenance history with its close-out notes, the technician's photographs, and the manufacturer's manual.